The `investigation-open` skill in Anthropic's claude-for-legal `employment-legal` plugin gives Claude its opening steps in a fixed order. First, Claude loads the plugin's configuration file:

```
~/.claude/plugins/config/claude-for-legal/employment-legal/CLAUDE.md
```

Next, it loads the `internal-investigation` reference skill and runs that skill's Mode 1 (Open). The configuration stored at that path survives plugin updates.